**Q: We approved a new connector for Claude Cowork, so everyone can use it right away, correct?**

Not necessarily. Connectors link Claude to apps and services so it can retrieve data and take actions in them, and many connectors are not usable until each user links their own account. For those connectors, approval by an administrator is not the last step.

When you announce that a new connector is approved and live in Claude Cowork, check whether it requires individual OAuth setup, where each person authenticates with their own account. If it does, include directions for authenticating in the announcement. Announcing newly approved connectors this way is part of the ongoing communications Anthropic recommends after a Claude Cowork launch.